An administrator building a custom role on a Claude Enterprise plan can't currently include automated GitHub pull request review among that role's capabilities. Turning the reviews on for the organization and choosing repositories falls to an Owner or Primary Owner, who also needs permission to install GitHub Apps in the GitHub organization. The feature that custom roles can't include is Code Review for Claude Code.